**Q: Claude gave me the vendor's MCP address but no menu clicks for adding it to Claude. Why the gap?**

The gap is deliberate. The Claude for Manufacturing plugin's `custom-connector` skill takes setup steps from a table in `reference/known-systems.md`, and that table does not say how a plant registers a vendor's MCP address with Claude. The skill therefore tells Claude not to invent it: no menu path, and no "ask your admin to enable it." Claude gives the address and what it needs. It then says that registering the address as a custom connector in Claude is done by whoever manages connectors for your Claude account.